`anthropic-thinking-prefix-mismatch` is a Claude API response header that diagnoses preserved-thinking failures, where a replayed thinking block no longer matches its conversation. Some responses reporting a drop carry it, as do some 400s returned when `prefix_mismatch_behavior` is `"error"`. Its `pattern` field hints at the shape of the edit, and its `changed_validated` field gives the first changed path in the request. Anthropic has not published the header and may change or stop it without notice, so use it if present and never depend on it.